**Where's the on/off switch for Claude remembering things about me?**

Go to Settings > Your Claude, or Settings > Memory if you have the older Settings layout. The toggle is called **Generate memory from chats**, and turning it on enables Claude's memory for your account.

To disable memory, click the same toggle and choose one of two options. Pause memory keeps what Claude has saved but stops it from using memory or making new memories. Reset memory permanently deletes all memories, including project memories, and can't be undone.

On Team and Enterprise plans, you can change this yourself unless memory is turned off for your organization. Enterprise members whose role is set to Custom also need memory in one of their custom roles.